**Q: I'd like to get involved with the enterprise side of MCP, but my calendar is already packed. How often does the Enterprise Interest Group meet, for how long, and is there a chat channel I could lurk in first?**

The Model Context Protocol (MCP) Enterprise Interest Group holds one Working Session a month, and it lasts 60 minutes. That time goes to discussing use cases, cataloging pain points and coordinating with other groups. For chat, the group's Discord channel is #enterprise-ig. You can also contribute between sessions, since problem statements and use cases are submitted asynchronously through GitHub Discussions or Discord threads.